`rejected` is the value of `programs.efs.status` (`Programs.Efs.Status` in C# and Go) that a user profile carries when Enterprise Frontier Safeguards (EFS) approval was declined or withdrawn. A platform that reads this status treats the customer as a customer without EFS. Marking the user profile as eligible a second time has no effect on the outcome.